# From profile to API call: following one federated request

This walkthrough traces how the Claude SDK turns a Workload Identity Federation profile into an authorized Claude API call.

**1. The profile supplies the parameters.** A profile is a named configuration file, such as `configs/production.json`:

```json
{
  "version": "1.0",
  "authentication": {
    "type": "oidc_federation",
    "federation_rule_id": "fdrl_...",
    "service_account_id": "svac_...",
    "identity_token": {
      "source": "file",
      "path": "/var/run/secrets/anthropic.com/token"
    }
  },
  "organization_id": "00000000-0000-0000-0000-000000000000",
  "workspace_id": "wrkspc_...",
  "base_url": "https://api.anthropic.com"
}
```

**2. The identity token is located.** Here the identity provider's JWT comes from the given path. Had the profile omitted `authentication.identity_token`, the SDK would use `ANTHROPIC_IDENTITY_TOKEN_FILE` or `ANTHROPIC_IDENTITY_TOKEN` from the environment.

**3. The exchange mints a token.** The SDK sends the JWT to `POST /v1/oauth/token` and receives a short-lived access token.

**4. The token is cached.** The file `<config_dir>/credentials/production.json` holds the cached `access_token`, its `expires_at` and a `version`. A `refresh_token` appears there for interactive sign-in. This file is secret, and the SDK writes it with mode `0600`.

**5. The scope limits each call.** The endpoints that the token can reach are set by the `oauth_scope` on the federation rule that `federation_rule_id` identifies. The scopes are `workspace:developer`, `workspace:inference`, `workspace:manage_tunnels`, `org:admin` and `flagged_messages:read`. Calling an endpoint outside the token's scope returns HTTP 403.